# Review: the tool list for a video-posting agent built on Claude

A developer building with the Claude API submitted this draft tool list for an agent, meaning a setup where Claude gets a goal and tools and chooses how to use them. The names are the developer's own.

```text
make_tutorial_video_and_post
make_product_video_and_post
make_slideshow_with_voiceover
```

**Finding 1: the tools are hyper-specialized.** Each one bakes in a complete task. Effective agents are built on reasonably abstract tools, not on tools this narrow.

**Finding 2: there is little to combine.** An agent's strength is that Claude can chain individually simple tools, often in unexpected ways, to satisfy surprisingly complex requests. Tools that already contain a whole job leave Claude almost nothing to chain.

**A comparison with Claude Code.** Claude Code ships without tools such as "Run Tests," "Create Migration," "refactor code" or "install dependencies." Claude accomplishes those tasks with basic tools instead, and for that reason it copes with countless programming scenarios that were never explicitly planned for.

**Suggested replacement.**

```text
bash
generate_image
text_to_speech
post_media
```

In this set, `bash` provides FFMPEG access for processing video, `generate_image` turns prompts into images, `text_to_speech` turns text into audio, and `post_media` uploads content to social platforms. Each tool does one general thing, and Claude can combine them creatively, which is the recommended practice when designing an agent.

**Verdict.** Changes requested: replace the three task-shaped tools with the four combinable ones.